**Q: Will shifting a `cache_control` marker, or changing some other top-level request parameter mid-conversation, invalidate earlier reasoning on Claude Mythos 5.2?**

Neither counts as an edit under the conversation check. Preserved thinking on the Claude API, which Claude Mythos 5.2 has, compares the `system` prompt, the `tools` and the earlier `messages` against what each replayed `thinking` block's `signature` recorded. It disregards `cache_control` markers and request parameters outside those three fields. The `prefix_diff.py` script, which diffs consecutive captured requests, skips the same differences because the API skips them. One caution: the signature also records the model that produced the block, and a separate model check decides whether the current model can read it, so switching models is its own question.